Skills used through the Claude Messages API, whether pre-built by Anthropic or custom, execute inside the container of the code execution tool and inherit its limits. The container has no network access, which rules out external API calls from a Skill's scripts. It also offers no package installation at runtime, which leaves only the pre-installed packages to work with. Write the scripts in an Agent Skill (a folder of instructions, scripts and resources) against those packages.